**Which tools cover checklists and labels in MeisterTask**

Checklists have two listed tools, `mt_checklists_create` and `mt_checklists_list`, while checklist items have three: `mt_checklist_items_create`, `mt_checklist_items_update`, and `mt_checklist_items_delete`. Labels are covered by `mt_labels_create`, `mt_labels_list`, `mt_labels_update`, and `mt_labels_delete`. A further tool is named `mt_batch_execute`. The shared `mt_` prefix marks the tools shown in the Claude marketplace for the MeisterTask MCP server, the link between an AI assistant and a workspace in the MeisterTask work management platform.